**Q: Our team reaches Claude through a cloud provider rather than Anthropic's own API. Is effort control available there, and what's its ZDR status?**

The effort parameter, which adjusts how many tokens Claude spends on a response, is stable across all of these platforms:

- Claude API
- Amazon Bedrock
- Amazon Bedrock (bedrock-runtime)
- Claude Platform on AWS
- Claude Models on Google Cloud (Anthropic managed)
- Claude Models on Google Cloud (Google managed)
- Microsoft Foundry

On ZDR (zero data retention), the feature is eligible, with one condition: restrictions apply to Covered Models. You also need a model that supports effort, such as Claude Opus 5.6 or Claude Sonnet 5.6.